**Q: We're cleaning up group names in our identity provider. We provision Claude Enterprise with SCIM. Does Claude pick up the new names, or do I have to do something?**

You have to re-sync. SCIM is the mechanism through which your identity provider (IdP) supplies user accounts and groups to your Claude Enterprise organization, and a group renamed in the IdP must be synced again on the Claude side. An admin does this at Organization settings → Organization and access → User provisioning → SCIM directory sync → Sync.

Treat the sync as part of the rename itself. While the IdP group name differs from what Claude.ai has configured, the people in that group lose access to the organization, and they stay out until the group mappings are updated.